**From what I gather, Anthropic's enterprise guide treats automating tasks as only part of what AI transformation means. Is that a fair reading?**

Yes. Anthropic's Enterprise AI Transformation Guide argues that "the real transformation goes deeper than task automation." In its account, AI-first organizations make better decisions faster, experiment continuously, and unlock insights buried in decades of institutional knowledge. The guide also says that such organizations turn every employee into a power user and every process into an opportunity for innovation. These are the guide's claims about what sets AI-first organizations apart, made in Chapter 06, "Your AI transformation starts today."